**Briefing: the Research Desk workshop and its SEC data skill**

Anthropic's GitHub repository anthropics/cwc-workshops contains the Research Desk, an SEC agents workshop for Claude Managed Agents. Participants build an equity research desk that reads SEC filings with the `edgartools` Python package and is operated through a self-hosted web console. The code is workshop sample code: it is not maintained, and contributions are not accepted.

*How work flows.* The user chats with a head of research agent. That agent staffs the desk by dispatching one filing analyst per ticker, using a custom tool that the app's own server fulfils. Each analyst hands work to sub-agent specialists, is graded by an outcome rubric, and records what it learned in a shared memory store.

*What it is written in.* The app uses Next.js and TypeScript. Python appears in only one place, the `edgartools` package, which runs inside the agents' sandbox.

*How agents learn to use the package.* A skill named `edgartools-sec-data`, stored at research-desk/skills/edgartools/SKILL.md, covers company lookup, filings, XBRL financial statements and filing sections such as Item 1A risk factors. It applies whenever a task involves SEC filings, 10-K/10-Q data or company financials. The package is preinstalled in the agent's environment, and the skill directs the agent to work in Python, through a script or `python -c`, rather than fetch sec.gov pages by hand.

*The first call of every session.* The SEC requires a contact identity on automated requests, so the skill has the agent set one before anything else:

```python
from edgar import set_identity
set_identity("Research Desk workshop attendee@example.com")  # use the EDGAR_IDENTITY value you were given
```

Exporting the `EDGAR_IDENTITY` environment variable before running Python does the same job.